Two things manage the cloud recordings of a Zoom Meeting: the settings of the Meeting product and REST APIs. That statement comes from the Zoom plugin, a Claude plugin for planning, building and debugging Zoom integrations. It appears in the plugin's Video SDK Linux note titled "Cloud Recording (Video SDK vs Meetings)", which Anthropic's knowledge-work-plugins repository on GitHub holds in the `partner-built/zoom-plugin` directory.